**Outcomes in Claude Managed Agents: how rubric quality shapes the grading loop**

An outcome in Claude Managed Agents (beta, header `managed-agents-2026-04-01`) is a statement of what finished work looks like. You send it as a `user.define_outcome` event with a task description and a rubric. The agent produces an artifact, and a separate grader with its own context window scores each iteration against the rubric and returns per-criterion gaps to the agent.

The grader judges every criterion independently. That design rewards criteria that can be checked one at a time. "CSV has a numeric `price` column" can be confirmed or denied by looking at the file. "Data looks good" has no clear pass condition, and criteria of that kind produce noisy revision loops.

Each time the grader finishes an iteration, the session emits a `span.outcome_evaluation_end` event whose `result` decides the next step. Three of the possible results show the rubric's effect most directly:

- `satisfied` is terminal for that outcome, and the session becomes `idle`.
- `needs_revision` sends the agent into another iteration.
- `failed` says the rubric fundamentally does not match the task. A description and rubric that contradict each other are one example. The session becomes `idle`.

Vagueness and mismatch therefore show up differently. A vague rubric makes the revise cycle noisy, while a rubric that conflicts with the task ends the outcome with `failed`.

Teams that have a good example of the deliverable but no written criteria can give that known-good artifact to Claude, have Claude analyze it, and turn the analysis into the rubric.